While reviewing a program her firm received, a paralegal finds a note on one module that relaxes a license condition. She asks whether that relaxation reaches the whole program. The program is under the GNU General Public License v3.0, which THIRD_PARTY_NOTICES.md in the anthropics/skills repository reproduces for FFmpeg 7.0.2.

Section 7 calls such terms "additional permissions": terms that supplement the License by making exceptions from one or more of its conditions. Their reach depends on what they cover. Those applicable to the entire Program are treated as though included in the License, to the extent that they are valid under applicable law. If they apply only to part of the Program, as with her module, that part may be used separately under those permissions, but the entire Program remains governed by the License without regard to them.